# Briefing: What Users Supply for a Plugin's MCP Authentication

This briefing answers questions about the user's side of authenticating to a Model Context Protocol (MCP) server from a Claude Code plugin. The answers follow the authentication reference in plugin-dev's mcp-integration skill.

**Which servers use browser-based OAuth?** The reference's list of known OAuth-enabled MCP servers has three items: GitHub (when available), Google services (when available), and custom OAuth servers.

**What can be done when OAuth gets stuck in an authentication loop?** Signing out and back in clears cached tokens. The other two recommended checks are the OAuth redirect URLs and the server's OAuth configuration.

**What does a user provide when a service takes API keys?** API keys are an alternative to Bearer tokens and are often carried in custom headers. The server entry refers to environment variables, and the user supplies their values:

```json
"headers": {
  "X-API-Key": "${API_KEY}",
  "X-API-Secret": "${API_SECRET}"
}
```

A service may also define its own headers, filled in the same manner:

```json
"headers": {
  "X-Auth-Token": "${AUTH_TOKEN}",
  "X-User-ID": "${USER_ID}",
  "X-Tenant-ID": "${TENANT_ID}"
}
```

**Must credentials for a stdio server be exported one by one?** No. The reference's documentation template for stdio servers offers a `.env` file as an alternative. That file is to be added to `.gitignore`, and it is loaded by running `source .env` or `export $(cat .env | xargs)`.